**Context gathering and repository choice in Claude Code and Slack**

In the Claude Code and Slack integration that Anthropic introduced on December 8, 2025, Claude gathers context from recent channel and thread messages in Slack and feeds it into the Claude Code session. The same context is used to automatically choose which repository to run the task on. That choice is made from the repositories the user has authenticated to Claude Code on the web.